To reach Claude Code's self-hosted Agent Proxy on port 8443 under the example Kubernetes rules, a pod must be in the `claude-runners` namespace and carry the label `app: claude-runner`. That includes pods that an orchestrator's `spawn-runner` hook starts, so add the label there. Port 8081 is open to a monitoring namespace that you name. Outgoing traffic may go to `kube-dns` on UDP and TCP port 53, and to `0.0.0.0/0` and `::/0` apart from the ranges you block. These rules, written for same-cluster runners and applied to all pods in the `agent-proxy` namespace, make up the NetworkPolicy `agent-proxy-network`.